**Organization settings > Tunnels** (https://claude.ai/admin-settings/tunnels) contains a page for each Claude Enterprise MCP tunnel, and an added certificate authority (CA) shows up on that page. The Compliance API also records the addition when the organization has that API turned on. Each of the two records travels to the organization through Anthropic's content delivery network (CDN).